# Error codes of Claude Tag Detach Bundle

Detach Bundle, the Claude API's beta Claude Tag endpoint for detaching a Bundle from a Slack channel or Slack workspace, has four error codes of its own:

- `api_key_scope_missing`
- `claude_tag_writes_not_enabled`
- `compliance_configuration_restricted`
- `organization_level_scoped_api_key_required`

Every one of them is returned with HTTP status 403, and the code is the value of `error.details.error_code` in the response body.